**Why 200 questions is too many for a 4-hour deposition**

Two hundred questions for a 4-hour deposition push the lawyer into skimming, and a skimming lawyer loses lines of questioning mid-sequence. Since the outline gets read aloud live, it belongs to oral advocacy, where being "too thorough" reads as unfocused, so the better course is 3-4 topics that matter. A deep record may still produce a long outline, in which case Claude should state that and mark where to collapse. This guidance comes from the deposition-prep skill in Anthropic's litigation-legal plugin.